Did the exposure range estimated at intake hold up? Answering that at the end of a litigation matter starts with the company's actual cost, which is the settlement amount plus fees plus injunctive or structural cost, set against the initial range. Where a reserve was taken, booked versus actual shows how accurate the reserve was. Anthropic's claude-for-legal repository gathers these figures in the final exposure step of the litigation-legal plugin's matter-close skill.